All comparison work runs on your own systems when you check which customers ("end customers") of your Claude Platform product qualify for zero data retention (ZDR), and Anthropic doesn't receive their names for it. Write your own tooling, or use the matching script from your account team. A parser should expect a header row, split domain values on semicolons, and handle companies that have no domains at all. The file it reads is the ZDR eligibility list CSV, whose two columns are `legal_name` and `domains`.